A junior attorney receives a demand letter on a brand-new dispute and tries to log it straight away. The dispute has never been set up in the department's matter log.

The `matter-update` skill in the litigation-legal plugin of anthropics/claude-for-legal tells Claude to refuse. It has a conflicts gate that it calls "unbypassable": before logging anything, Claude checks `_log.yaml` for the matter's slug, its identifier. If the slug is missing, Claude declines and routes the user to:

```
/litigation-legal:matter-intake
```

The reasoning is that intake runs the conflicts check and creates the matter workspace. The scripted refusal says, "I won't append history to an unmanaged matter — the conflicts check is the gate, and there's no `history.md` to append to until the matter is intaken." The attorney must run intake first and log the letter afterward.